**When Agent Proxy adds a credential to a request**

A request leaving Claude's sandbox during a Slack channel task picks up a credential only if its destination matches that credential's rule. Agent Proxy, which sits at the sandbox's network boundary, then adds the credential and sends the request on. A match is not always decisive, because an allowed domain can take priority over a federated connection, and in that case the request is forwarded with no credential. In Claude Tag, the rule being matched is the credential's allowed websites.